**Our platform group doesn't want to hand out IAM roles to every product squad that experiments with Claude on Amazon Bedrock. Is there a lighter way in?**

Yes: Amazon Bedrock accepts a bearer token as an alternative to AWS credentials. A team that holds one can call Claude without managing AWS credentials, IAM roles or account-level permissions, which is why the option suits corporate environments.

There are two ways to deliver the token. The first is the `AWS_BEARER_TOKEN_BEDROCK` environment variable, which the Anthropic SDK reads when it resolves credentials from the environment. The second is to pass it to the SDK client in code, as this Python client does:

```python
from anthropic import AnthropicBedrock

client = AnthropicBedrock(
    api_key="your-bearer-token",
    aws_region="us-west-2",
)
```